A salesperson who keeps contacts and deals in HubSpot and wants to handle that work from inside Claude can use a plugin made for the purpose. It adds skills to Claude that span the whole sales day, from the morning brief through call preparation and follow-ups to pipeline review. The plugin is called HubSpot Sales, and its marketplace page is claude.com/marketplace/plugins/hubspot-sales.